**Q: Our worker authenticates fine on first boot, then hits `jti_reused` after a crash and restart. Same token file, same config. Why?**

The unchanged file is the cause. With Workload Identity Federation, a JWT that has a `jti` claim can be exchanged for a Claude API access token only once by default. The restarted process read `ANTHROPIC_IDENTITY_TOKEN_FILE` and presented a token that it had already exchanged.

A process that never restarts can fail the same way. The Anthropic SDK rereads the file at each refresh, and a refresh that finds an unrotated token is also rejected with `jti_reused`. The file needs a new JWT before each refresh, so rotate it well within the lifetime of the minted Anthropic token to stay ahead of the refresh schedule.